A bike shop's chat assistant starts by helping customers choose a model, then moves on to scheduling a fitting. On Claude Sonnet 4.6, the developer handled the transition by starting a fresh conversation with new instructions and a different set of functions, pasting in a recap.

Claude Sonnet 5.6 offers two mid-conversation changes that fit this case. The app can add system messages partway through a conversation, so the scheduling instructions can arrive at the moment they become relevant. It can also change tools partway through, a capability that is in beta.

Both are new to developers migrating from Claude Sonnet 5, Claude Sonnet 4.6, Claude Sonnet 4.5, Claude Sonnet 4 or Claude Haiku 4.5. To retire a tool, use the beta `tool_removal` block, because simply dropping it from the request counts as an edit on Claude Sonnet 5.6.